**`last_assistant_message` (Claude Code hook input)**

`last_assistant_message` is a field that Claude Code 2.1.47 added to the inputs of two hooks, Stop and SubagentStop. It holds the text of the final assistant response. Because the text arrives in the hook's input, a Stop or SubagentStop hook can use it directly and has no need to parse transcript files to find what the assistant said last.